# How to fetch every attachment in a project with the Compliance API

The Compliance API gives Claude Enterprise organizations access to the attachments of their claude.ai projects. You need a Compliance Access Key with the `read:compliance_user_data` scope and the project's ID.

**1. List a page of attachments.** Send a `GET` request to the List project attachments endpoint, with the key in `x-api-key` and the version header set to `2026-10-21`:

```bash
curl --fail-with-body -sS -G \
  "https://api.anthropic.com/v1/compliance/apps/projects/claude_proj_01KGp4eZNug9ri4kE35RSppq/attachments" \
  -H "x-api-key: $ANTHROPIC_COMPLIANCE_ACCESS_KEY" \
  -H "anthropic-version: 2026-10-21"
```

**2. Read `type` on each entry.** Attachments come in two shapes, and each shape has its own content endpoint, so your code has to branch on this field.

**3. For `project_file`, call Download file content.** These entries are uploaded files, for example PDFs, images and spreadsheets. Their IDs begin with `claude_file_`. In the new projects experience, where a project is one ongoing conversation that Claude coordinates, the prefix is `claude_proj_file_`.

**4. For `project_doc`, call Get project document content.** These entries are plain-text documents whose MIME type is always `text/plain` and whose IDs begin with `claude_proj_doc_`. A Word file can land in this group, because claude.ai converts some documents to text when they are added to a project.

**5. Continue to the next page.** Take the opaque `next_page` token from the response and send it as the `page` query parameter on the following request. Stop when `has_more` is `false`. A short or empty page is not a stopping signal, since a page can hold fewer entries than `limit`, or none, while `has_more` is still `true`.